**Why a newly published connector isn't marked Verified**

An author whose remote MCP server has just gone live in the Claude directory might look for a Verified label and not see one. That is the normal starting state. Publication alone doesn't grant Verified status, which a listing reaches through connector verification. The default label applied to a published connector is Community.